An Admin at a design agency opens a list of sessions in his team's Claude usage analysis. Every row says "User," no session ID appears, and he finds no way to see names. He assumes the data failed to load.

This is how smart reports on Claude Enterprise behave by default. Whether viewers can ever see who ran a given session is controlled by an optional toggle, "Allow attribution to individual users," in the Analytics section of Organization settings > Capabilities. It is off by default. While it is off, every drilldown, the view of sessions behind a chart, shows "User" in place of a name and hides session IDs.

An Owner or Primary Owner can turn the toggle on, after which each reveal of names is logged. Smart reports should not be used to evaluate individual performance or make employment decisions.